**Last I checked, Claude topped out at 200K tokens of context. Is long input still a weak spot?**

That figure belongs to older models such as Claude Opus 4.5 and Claude Haiku 4.5, which have a 200K-token context window. The latest models, Claude Fable 5.2, Claude Opus 5.6, Claude Sonnet 5.6 and Claude Haiku 5.5, each have a 1M-token context window and a maximum output of 128K tokens.

Long input is a listed strength: Anthropic counts long-context handling among the things current Claude models excel at, next to reasoning and coding. A task like reading through a large codebase and working out where a bug comes from draws on all three.